Suppose a set of instructions, a couple of templates and a helper script all serve one job, and Claude should pick them up by itself whenever that job comes up. Claude Platform has a packaging unit for this. It holds instructions and metadata, treats scripts and templates as optional extras, and extends Claude's functionality one module at a time. Supported models, claude-sonnet-5-5 among them, apply the package automatically when it is relevant. The unit is a Skill, and the feature is called Agent Skills.